Two data handling entries describe Claude Platform's stored-file feature: Not eligible for zero data retention, and Not eligible for HIPAA. A developer matching these entries to actual API traffic needs to know which path they cover. They belong to the Files API, which holds uploads identified by `file_id`, and the applicable endpoint named for them is `/v1/files`.